Before spending an afternoon on a recorded session, Priya, a backend developer new to agent work, wants to know what she will actually come away able to do. Her lead has asked her to get something running in the cloud and eventually take it to production.

The listing for "Deploying multi-agent systems using MCP and A2A with Claude on Vertex AI," an on-demand webinar from Anthropic and Google Cloud, names four learning outcomes. MCP is Model Context Protocol and A2A is the Agent-to-Agent protocol. The webinar teaches how MCP and A2A complement each other, how to deploy an MCP server on Google Cloud, how to start building servers and clients from scratch for these standards, and how to use advanced implementation patterns for production development. For Priya, the deployment topic fits her first task and the production patterns fit her later one.